**The top cause of failed video or audio in Zoom's web video sessions**

When video or audio fails in a custom browser session built on the Zoom Video SDK for Web, the leading cause, by the ranking in the Zoom plugin's video-sdk/web skill (Anthropic's knowledge-work-plugins repository), is fetching the media stream too early. An app that asks for the stream before the session join has finished receives undefined. The remedy is to await the join first and only then call `client.getMediaStream()`.

```javascript
await client.join(topic, signature, userName, password);
const stream = client.getMediaStream();
```